An owner asking what Anthropic does with their data in Claude will find that the answer turns on the plan. Team and Enterprise plans fall under one policy, while individual plans have their own. That split is worth checking for anyone running workflows on accounting, payments, CRM or email tools through the Claude for Small Business plugin.